Similarweb's plugin for Claude covers mobile apps as well as websites, and two of its 22 listed tools are for apps. One is get-app-engagement-installs-penetration, whose name refers to engagement, installs and penetration. The other is get-app-app-store-rank, whose name refers to app store rank. They are the only tools on the plugin's Claude marketplace page that begin with "get-app-".